`client.beta.messages.create` in the Anthropic Python SDK can get images from a Model Context Protocol (MCP) tool through the beta MCP connector. The call defines the server in `mcp_servers`, enables its tools with a matching `mcp_toolset`, and passes `mcp-client-2026-11-21` in `betas`. The URL and token are placeholders to replace with those of a server that can draw a chart.

```python
client = anthropic.Anthropic()

response = client.beta.messages.create(
    model="claude-opus-5-6",
    max_tokens=4096,
    messages=[{"role": "user", "content": "Chart our revenue by quarter."}],
    mcp_servers=[
        {
            "type": "url",
            "url": "https://example-server.modelcontextprotocol.io/sse",
            "name": "example-mcp",
            "authorization_token": "YOUR_TOKEN",
        }
    ],
    tools=[{"type": "mcp_toolset", "mcp_server_name": "example-mcp"}],
    betas=["mcp-client-2026-11-21"],
)

print(response)
```